Devon owns the organization for a small research office within a larger agency tenant in Claude for Government. His staff write reports in Word all day and want Claude available there, but his attempt to enable it for his own office gets nowhere. The tenant administrator had switched that product off.

The product is Claude for Microsoft 365, the add-in for Excel, Word, and PowerPoint. Its switch sits under **Product availability** on the **Config** page in the admin portal, along with the **Claude Desktop** and **Claude Code** switches. Turning off any of these three stops the members that the setting applies to from using that application. An organization cannot turn on a product that the tenant has turned off, so Devon can't override the decision at his level. He has to ask the tenant administrator to change the tenant's setting first.